**Questions and answers about DevExpress Blazor Components**

*What is DevExpress Blazor Components?*
It is a plugin offered in the Claude marketplace, made up of DevExpress Blazor skills. Engineering and Code are the two categories in which it appears.

*Which areas does it say it covers?*
Its summary reads: "DevExpress Blazor skills: AI Chat, charts, gauges, Grid, Treelist, Pivot Table, Scheduler, Combo Box, Ribbon, and Toolbar."

*Does anything in the plugin connect to an outside address?*
Yes. Dxdocs, one of the items included with the plugin, connects to api.devexpress.com.

*Which skill handles drop-down lists?*
That work belongs to `devexpress-blazor-combobox`. The skill builds and configures the DevExpress Blazor ComboBox, a drop-down/select editor whose component name is DxComboBox.

*What kinds of Blazor apps is DxComboBox for?*
Blazor Server, WebAssembly and Hybrid apps are the three named for it.

*Can the ComboBox skill help when the list's data arrives asynchronously?*
Data binding is one of its stated uses, and both sync and async binding are included.

*What about letting users narrow down a list of options?*
Searching and filtering are also among the uses given for `devexpress-blazor-combobox`.

*How does the summary's "Combo Box" relate to the other names?*
Three labels refer to the same area. "Combo Box" is the wording in the plugin's summary, `devexpress-blazor-combobox` is the skill's name, and DxComboBox is the component that the skill builds and configures.